Midway through a long data-cleaning job, Chen edits his Claude Code preferences file to pick another model and a higher effort level. His permission edits took hold right away earlier that day, yet these two changes seem to do nothing.

Claude Code reloads most settings when a file changes, but it reads some keys only once, at session start. An edit to one of those keys doesn't reach the running session. The ones Chen touched belong to this group, and each has an in-session command:

* For `model`, he runs `/model` to switch mid-session.
* For `effortLevel` and `modelSettings`, he runs `/effort` to change effort mid-session.

After a `/model` switch, the first request re-reads the whole conversation uncached, because each model has its own prompt cache. Administrators meet the same startup-only behavior: some admin-side keys, such as `requiredMinimumVersion`, also wait for a restart.